**Q: What labels should I log per attempt in my Claude app's eval so the zeros are interpretable later?**

A: Record a failure class for each attempt, chosen from four:

- refusal
- harness-or-serving error
- timeout
- genuine failure

The classes matter because a zero can mean different things. A safety refusal is not a capability failure, so report zeros from refusals separately from zeros caused by lack of capability instead of averaging them into one score. An attempt that the harness (the code running the eval) killed is neither a refusal nor a capability miss, so it stays out of both groups. This bookkeeping applies throughout eval hill-climbing, where you change the app and re-run the same eval each round.